The **Trigger** row in Claude Code's **New scheduled task** dialog sets how a cloud scheduled task starts. **Schedule** takes a preset frequency for a recurring run. **GitHub event** takes a repository, the event to react to, and optional filters. **API** lets an HTTP POST to the task's own endpoint, sent with a bearer token, start a run. Clicking **+** at the end of the row adds further triggers to the same task. Cloud scheduled tasks, formerly routines, are in research preview.